**Q: For the adversarial reviewers in the Claude Code Migration Kit's judge setup, it's fine to just let them use whatever model my session is on, right?**

No. The 00b judge-setup prompt says to run the two adversarial reviewers, which check that rewritten tests did not weaken any assertion, on `[reviewer model]`. That placeholder is filled from the Model plan signed off at the feasibility gate.

If the reviewers inherit the session's default model instead, the prompt counts that as a deviation, and the deviation has to be logged. Its wording is: "inheriting the session default is a deviation; log it."